A payer that has not supplied a custom template can still get a prior authorization notification letter. In that situation two inputs shape the letter: the type of decision and the available data. This is the documented fallback behavior of the Prior Authorization Review skill from the anthropics/healthcare repository, and it applies only when no custom template is found.